An astronomy-outreach chatbot is deployed twice, once on the Claude API and once on Claude Models on Google Cloud (Anthropic managed). Its developer wants a single allowlist of models that skip reasoning for "How far is Mars?" yet work carefully through orbit questions.

Adaptive thinking gives that behavior, since Claude determines for each request whether to think and for how long. The two platforms share these supported models:

* Claude Fable 5.2, 5.1 and 5
* Claude Mythos 5.2, 5.1 and 5
* Claude Opus 5.6, 5.5, 5, 4.8, 4.7 and 4.6
* Claude Sonnet 5.6, 5.5, 5 and 4.6
* Claude Haiku 5.5

They differ by one entry. Claude Mythos Preview is listed on the Claude API and is absent from Google Cloud (Anthropic managed), so a shared allowlist should leave it out. On each platform, the Messages API and Managed Agents list the same models.